`contact_center_queue:write:admin` is the Zoom classic OAuth scope for managing contact center queue information, listed in the Zoom plugin's classic scopes reference in anthropics/knowledge-work-plugins. It covers creating, updating and deleting queues, including batch creation with a template and batch deletion. It covers assigning and unassigning queue agents, supervisors, teams, dispositions and disposition sets, updating a queue's operating hours and interrupt settings, assigning and removing inbox access queues, and scheduling a callback on a queue. Creating business hours and creating a closure set are associated with it too.